**Q: Before I run it: what actually happens when I log in with Claude's `ant` CLI? I belong to two organizations and don't want to end up in the wrong one.**

You get to choose. Run:

```bash
ant auth login
```

The command opens your browser for the sign-in. On your first sign-in, since you're a member of more than one organization, you select the organization. Next you select a workspace within it. The organization choice applies only to people who belong to several.

When that's done, the `ant` CLI saves an access token on your computer. The token is short-lived, represents you, and is valid for the workspace you picked. This flow is for accounts in the Claude Console (`platform.claude.com`).